Reading a Claude-generated conversation summary is possible, because it arrives as plain text, but resending an edited version is not the supported path. The summary travels with a signature, and future Claude API requests have to carry the whole object unchanged. That object, shaped `{"type": "compaction", "content": "<readable summary text>", "signature": "..."}`, is the `compaction` block produced by on-demand compaction, a beta that uses the `compact-2026-09-04` header.